Azure subscriptions anchor the data handling arrangements for Claude in Microsoft Foundry. Anthropic configures what it retains from Foundry calls separately for each subscription. Legacy zero data retention (Legacy ZDR) is enabled for a subscription, and so is the HIPAA configuration that HIPAA readiness requires. If the same customer also has a Claude Console organization, that organization's retention settings, zero data retention of any kind included, do not apply to Foundry calls.